**Deprecated means broken, right? Is our tunnel certificate job about to fail?**

We noticed the Admin API call we use to register MCP tunnel certificates is marked deprecated. I assumed we have to rewrite it today or it stops working.

**Answer:** It isn't broken yet. Existing integrations that call `POST /v1/organizations/tunnels/{tunnel_id}/certificates` continue to work for the length of the migration window. Keep sending `mcp-tunnels-2026-05-19` in the `anthropic-beta` header and keep using the `org:manage_tunnels` scope.

That grace period does end, because the endpoint will be removed after the window. Plan a move to `/v1/tunnels` on the Claude API, which replaces it and uses the `mcp-tunnels-2026-06-22` beta header with a WIF token scoped to `workspace:manage_tunnels`.